**Q: Claude Code `/goal` stuck waiting on background tasks. Waits forever? Can I control that?**

Claude Code 2.1.234 (August 17, 2026) ended the indefinite wait. When background tasks kept a goal waiting for 30+ minutes, Claude began checking in on them. To opt out of the check-ins, set this environment variable to zero before starting Claude Code:

```bash
export CLAUDE_CODE_GOAL_CHECKIN_MINUTES=0
```

A related change followed in 2.1.236 (August 19, 2026): an idle session whose goal was parked behind long-running background work began checking in automatically after 30 minutes, then 1h, then 2h, instead of waiting for you to return.